Only two arguments differ from one Claude beta to the next in Python code that targets Amazon Bedrock's `bedrock-runtime` endpoint: the beta's name and the parameter that the beta adds. For compaction on demand, which summarizes a conversation, the pair is:

```python
betas=["compact-2026-09-04"],
compaction={"type": "summarize"},
```

For a different beta, substitute its name and its own parameter. InvokeModel reads betas from the request body rather than a header, and the Anthropic Python SDK puts them there when you give the `betas` list to `client.beta.messages.create` on an `AnthropicBedrock` client. Models numbered 4.6 or lower need the last major SDK version before API version `2026-10-21`.